**Q: How does my self-hosted worker figure out which function goes with which tool declared on a Claude Managed Agents agent? I don't see an ID anywhere.**

The `name` does that job. A custom tool (beta) has two halves: a `custom` entry in the agent's `tools`, and an implementation registered with the worker. Both must use the same name. An entry with `"name": "get_order_status"` pairs with this Python function:

```python
@beta_async_tool
async def get_order_status(order_id: str) -> str:
    """Look up an order in the internal fulfillment system by order ID."""
    return f"Order {order_id}: shipped"
```

The worker responds only to tools registered with it. When a declared tool is served by no worker or client, the session pauses with a `requires_action` stop reason until something posts the result.